Kling 3 Pro has its own model page in the QuickDesign skill, which ships with the @quickdesign/cli command-line tool in the anthropics/claude-plugins-community repository on GitHub. The page gives the model the slug `kling-3-pro`, places it in the category `video_generate`, names `fal` as its provider and sets its status to "budget". It describes Kling 3 Pro as a cinematic motion model. The metadata at the top of the page reads:

```
slug: kling-3-pro
category: video_generate
provider: fal
status: budget
```